Jun maintains a documentation site on GitHub and is tired of typo fixes sitting for days. He wants Claude to sign off on them, though he still expects something to examine each change first.

Claude Approvals can do this. It is a pull request check in public beta for Team and Enterprise plans as part of Claude Ship, driven by rules in `.claude/approvals.yml`. Setting `claude: approves` on a rule lets Claude approve, but that setting carries a warning: Claude can approve an unreviewed change, which is one way a pull request can merge without human review.

To get a review first, Jun should write the policy to let Claude approve only when Code Review passes. Code Review is another Claude Ship agent that can review each pull request automatically. On paths where Claude shouldn't approve at all, he uses `claude: comments` instead.